An associate at a Chicago firm has a set of documents that an opponent produced in a lawsuit, and she wants to know whether anything limits what she can do with them. The privilege-log-review skill, part of the litigation-legal plugin in Anthropic's claude-for-legal repository, raises this point before work on litigation documents starts.

For the US, the skill says that protective orders and Rule 26(c) may restrict the use of documents obtained in discovery, in a way similar to the England & Wales limit that confines disclosed documents to the proceedings in which they were disclosed. Its instruction is short: "Check the order."

If her case were in another jurisdiction, the skill notes that similar restrictions commonly apply there too, and the local rule should be checked. Her next step is to read the protective order in her own case.